# Questions and answers: evaluations at Doppel

Doppel, the subject of an Anthropic customer case study, uses Claude in a self-healing loop that proposes fixes when its phishing detection makes a mistake. Evals decide both which fixes advance and which models Doppel uses.

**What does Doppel test against?** Every main workload has a golden dataset of labeled examples and a sealed holdout set that no model is tuned against. The Applied Cyber team, made up of red-team and blue-team specialists, maintains both.

**How do the tests shape model choice?** The hardest problems get the most capable models. High-volume work such as alert triage gets an accuracy bar first, and then the model with the best cost-performance tradeoff.

**What happens at a model release?** Usually within a day, an automated suite scores the newcomer on the golden datasets and holdout set and compares accuracy and cost with the model in use. Switching is the call of the machine learning engineer who owns the problem area.

**Can the loop alter its own grading?** No. Detection logic is open to it, but the evals it is graded against are not, and the model that approves a change is never the one that proposed it. Because the system doesn't see the sealed holdout, a change that merely fits its examples shows up there as a regression.

**How is noise handled?** A Doppel-built system identifies noisy evaluation cases, scrutinizes them further and caches case-level judgments. This yields the statistical significance of multiple evaluation runs at a fraction of the cost.

**Is there an example?** When the classifier overweighted a mismatch between sender and signature name, it flagged routine Google Workspace notifications as malicious across customer mailboxes. The loop proposed a rubric change, checked generalization and scored it against the evals. The patch was ready within hours, with no customer action required.